The Cogent case study on claude.com describes a gap between finding vulnerabilities and fixing them. Scanners at large enterprises can surface thousands of findings daily, but teams must still determine which findings matter, who owns the fix and what the exact remediation steps are. Answering means pulling data from scanners, endpoint detection tools, asset inventories, threat intelligence feeds and configuration databases, then synthesizing it manually. Because this work is slow and often inconsistent, high-severity vulnerabilities can sit open for days or weeks.